"Which container does the agent's orchestration script run in?" asks an engineer on a drone survey reporting product. She assumed that every piece of code an agent writes lands in a sandbox.

With dynamic workflows (in beta) on self-hosted Claude Managed Agents, the assumption has an exception. The script that an agent writes to start many agents runs inside the server's own process, and it is the only agent-written code that does. Its isolation comes from an interpreter, which keeps the script from reaching files, the network, other programs, environment variables, credentials and other sessions. There is no sandbox around that interpreter.

The feature is on by default. Her team should keep it on only if the organization accepts agent-written code running outside a sandbox, and otherwise turn it off.